Before writing any Java, the developer of a bike-rental support agent has to choose who drives the conversation with Claude: her own loop or the SDK. The agent has three custom tools, for station availability, pricing and opening hours.

For a custom-tool agent on the Messages API, the default is the tool runner (beta in the Java SDK), which is recommended over a manual loop. It calls the API, runs the requested tools and feeds the results back until Claude stops calling them. Her three lookups fit it.

The choice changes to the manual agentic loop, where her code performs those steps, if the agent needs human-in-the-loop approval, custom logging or conditional execution. A refund tool that waits for a staff member's sign-off would be such a case. Async tools also require a hand-written loop, because the runner doesn't support them.